Checking gateway traffic, an administrator named Oksana notices that a team's summary script never appears there. The script is a hook that launches a second copy of the command-line tool with `claude --bare`.

On a computer that follows the Enterprise Admin Console, a hook, MCP server, or credential helper can start `claude` with `--bare` or with another configuration directory. That second `claude` sends its requests to the address that the computer's managed settings, the project's settings, or the developer set. When none of them set an address, requests go to the Anthropic API or to the cloud provider's default address.

Oksana has two choices. To route the script through the gateway, she sets the address in the managed `env`, for example as `ANTHROPIC_BASE_URL`. To stop such launches, she sets `enforceAnthropicSignIn` in the managed settings, and Claude Code then refuses that `claude`.